The Claude Tag API (beta, available only to Claude Enterprise organizations) can change a Bundle attached to any of four kinds of places: channels, group direct messages, workspaces, or the organization's Slack defaults. Slack defaults refers to Claude Tag's **Slack** page in claude.ai. A channel rule, which applies a Bundle to channels by name, also leaves the Bundle open to changes through the API.